# How to prepare a Postgres database for the Claude apps gateway

The Claude apps gateway is the container you deploy between developers' Claude Code sessions and your inference upstream. It keeps its state in a PostgreSQL database, and four choices need to be right before the first boot.

**1. Pick PostgreSQL itself.** Self-hosted and managed PostgreSQL both work, at the gateway's minimum supported version or later. A product that only implements the Postgres protocol, such as a distributed SQL database, isn't supported.

**2. Give the gateway a single address.** The `store.postgres_url` setting in `gateway.yaml` accepts one host. For a database with several nodes, point it at whatever sits in front of them: the managed service's endpoint, a load balancer, or a virtual IP. Then set `store.readiness_grace_seconds` to longer than a failover takes, for example `300`, so signed-in developers keep working through it. That key needs Claude Code v2.1.282 or later on the gateway server, and an earlier gateway refuses to start when it finds the key. With spend limits on and the default fail-open behavior, requests through a replica that stays ready are unmetered until Postgres recovers, so keep the value as low as covers your failover.

**3. Verify the database's certificate.** Put `sslmode=verify-full` in the `store.postgres_url` value and use a host name that appears in the database's certificate. Add the database's CA certificate to the file that `NODE_EXTRA_CA_CERTS` points to. The Google Cloud deployment guide uses `sslmode=require`, which encrypts the connection but doesn't verify the certificate.

**4. Let the role create and alter tables.** The gateway runs its own schema migrations at boot and on every upgrade, building its data tables and a `_migrations` table. A database or schema dedicated to the gateway keeps that grant narrow.